Still running on claude-opus-4-8, a podcast's guest-booking service is about to gain a feature that fills in speakers' online contact forms. Its maintainer wonders whether web actions force a model upgrade first.

They don't. Claude's browser use tool (`browser_toolset_20260801`) supports claude-opus-4-8. The full set of supported models, by family:

- **Opus:** claude-opus-5-6, claude-opus-5-5, claude-opus-5, claude-opus-4-8
- **Sonnet:** claude-sonnet-5-6, claude-sonnet-5-5, claude-sonnet-5
- **Haiku:** claude-haiku-5-5
- **Fable:** claude-fable-5-2, claude-fable-5-1, claude-fable-5
- **Mythos:** claude-mythos-5-2, claude-mythos-5-1, claude-mythos-5

The maintainer can leave `model` as it is, add `{"type": "browser_toolset_20260801"}` to the `tools` array of the Messages API request, and have the service run the resulting calls in its own browser. A later switch to any other ID above keeps the tool supported.